**`CLAUDE_CODE_OVERLOADED_RETRY_BASE_DELAY_MS`**

`CLAUDE_CODE_OVERLOADED_RETRY_BASE_DELAY_MS` is the starting delay, in milliseconds, of the backoff Claude Code uses between retries of a request that the API rejects with a `529` overloaded error. The default is 500. Raising it, up to 32000, spreads the retries over a longer window when the API is at capacity. It has no effect when `CLAUDE_CODE_RETRY_WATCHDOG` is set to `1` or when the rejected request was sent in fast mode. It requires Claude Code v2.1.292 or later.

```bash
export CLAUDE_CODE_OVERLOADED_RETRY_BASE_DELAY_MS=5000
```